**`MemoryVersions.Redact` for Bedrock memory stores (Anthropic Go SDK, beta)**

`client.Beta.Bedrock.MemoryStores.MemoryVersions.Redact` redacts one version of a memory in a Bedrock memory store. This beta method of the Anthropic Go SDK sends `POST /v1/memory_stores/{memory_store_id}/memory_versions/{memory_version_id}/redact`. The caller passes a context, the memory version ID as a string, and an `anthropic.BetaBedrockMemoryStoreMemoryVersionRedactParams`. It returns `*anthropic.BetaManagedAgentsBedrockMemoryVersion` and an `error`.

```go
client.Beta.Bedrock.MemoryStores.MemoryVersions.Redact(
    ctx context.Context,
    memoryVersionID string,
    params anthropic.BetaBedrockMemoryStoreMemoryVersionRedactParams,
) (*anthropic.BetaManagedAgentsBedrockMemoryVersion, error)
```